A test rig taps the touchscreen of a train-ticket machine at points Claude chooses. Screens are already resized to fit the model's limits, but the developer also adds a blank margin and divides results by the camera's original size. Taps miss.

When an image is pre-resized for the Claude API, send it unpadded. Claude handles padding, and padding doesn't shift the coordinate origin. Ask explicitly for pixels in the prompt:

```text
Return the click point for the Submit button as [x, y] in pixel coordinates.
```

The returned values apply directly to the image that was sent. For normalized coordinates, meaning fractions of width and height, divide by the sent image's dimensions, never the original or padded ones. As an example, a 1075×1520 image resized to 924×1307 for a standard-tier model is padded to 924×1316, and the divisors are 924 and 1307.